Over months of terminal use, a site reliability engineer named Olu has tuned Claude Code on his workstation with personal preferences, shell variables and a few local tool servers. None of it shows up when he asks Claude for help in Slack.

Claude Tag, Anthropic's Slack app, runs each session in a sandbox that can't read a user's machine. Four kinds of local settings therefore never load: the `~/.claude` directory, a personal `settings.json`, the shell environment, and locally configured MCP servers. Olu loses nothing on his workstation, because all of these still apply when he runs Claude Code in the terminal.

For most local settings, an admin sets a counterpart that covers the whole channel, such as a default model or environment variables, so Olu should ask his admin. A few settings have no counterpart at all; effort level is one.